**Four fields for a system-to-system FHIR token request**

A service that already holds a signed JWT needs four fields in its POST to the token endpoint: `grant_type=client_credentials`, a system scope such as `system/*.rs`, `client_assertion_type=urn:ietf:params:oauth:client-assertion-type:jwt-bearer`, and `client_assertion` set to the JWT. It reads `access_token` from the response and attaches it to later FHIR calls as `Authorization: Bearer <token>`. This exchange belongs to SMART Backend Services authorization, documented in `smart-auth.md` in the fhir-developer skill of Anthropic's Claude for Healthcare plugin.